**Comparing the three role components of Infor Industry AI for Claude**

The Infor Industry AI for Claude plugin includes four components. One of them, `m3-foundation`, is for any role. The other three, `m3-buyer`, `m3-production-planner` and `m3-customer-service-rep`, each run one role's work in Infor M3, and they differ in the kind of order they deal with and in what they deliver.

*Purchase orders.* These belong to `m3-buyer`, which runs the operational buyer's work. Its morning view shows what needs attention today, and the ranking follows the orders that depend on each item. The component also covers purchase orders that are late, unconfirmed, blocked or not yet sent.

*Manufacturing orders (MOs).* These are the subject of `m3-production-planner`. It identifies which MOs are at risk and gives the reason, with four kinds of cause named in the plugin's Claude marketplace listing: material, semi-finished goods, competing MOs and capacity. Options to fix each one come with the finding.

*Rush or expedited orders.* The `m3-customer-service-rep` component handles these for the rep. It captures and creates the order, then checks credit, stock and supply. The outcome goes one of two ways: the requested date is met, or the component says honestly that it cannot be met.

Set side by side, the buyer receives a ranked view of the day, the planner receives a diagnosis with options, and the rep receives a created order with an answer about the date.